Comparing child organizations' Claude usage side by side takes a key created at the parent organization level, with the `read:analytics` scope. In the beta Usage and Cost Analytics API, that key may group by `organization_id` or narrow with the `organization_ids` filter, while every other caller gets an error rather than empty results. Go code names the filter `OrganizationIDs`, C# `OrganizationIds`, PHP `organizationIDs`, Java `organizationIds`, and curl `organization_ids[]`.